Rosa is a plumber who also answers the phone, writes the ads and sends the invoices. Reports full of acronyms leave her unsure what to do, so she sets them aside.

The growth-pulse skill in Anthropic's small-business plugin (anthropics/knowledge-work-plugins) tells Claude to avoid marketing vocabulary the owner doesn't use. Its audience is owner-operators, often the entire marketing department, and funnel-speak makes the pulse, the skill's growth report, feel written for someone else. The gotchas file gives this as the bad version:

```
Top-of-funnel velocity improved while MQL-to-SQL conversion degraded.
```

The good version says it in everyday words:

```
More new leads came in than last month, but fewer of them turned into real
opportunities.
```

Both sentences report the same finding; the file notes that one of them gets acted on.